**If I type `/brief` with nothing after it in the legal plugin, it defaults to the morning summary, right?**

No. In the legal plugin of Anthropic's anthropics/knowledge-work-plugins repository, the `/brief` skill tells Claude to ask which type of brief you need when no mode is specified. To skip that question, name the mode yourself:

```
/brief daily              # Morning brief of legal-relevant items
/brief topic [query]      # Research brief on a specific legal question
/brief incident [topic]   # Rapid brief on a developing situation
```

The morning summary you have in mind is `/brief daily`. The skill's argument hint lists the same three choices as `[daily | topic <query> | incident]`.